**I've used Claude Code in my terminal for a while and assumed the cloud version feels the same. How does my local workflow actually differ?**

Your local sessions, in a terminal or editor, usually follow a synchronous loop: you send a request, wait while Claude responds, check the changes, and then send the next request. That loop gives you fine-grained control over each step. The cost is attention, because you have to stay involved from start to finish. A Claude Code cloud session, which runs on cloud infrastructure with code from GitHub, drops that loop. You assign a larger task, Claude proceeds independently, and you review the work once it is complete.